# Timeline: a disabled encryption key seen from a Compliance API exporter

An exporter reads transcripts of local sessions (sessions run on users' machines) for three linked organizations, A, B and C, through `GET /v1/compliance/apps/sessions/local/{session_id}/messages`. Organization B uses a customer-managed encryption key.

**Monday, 02:00.** An administrator disabled B's key earlier that night. The exporter is partway through one of B's sessions when a page returns 503 with "Captured content is temporarily unavailable. Try again shortly." Nothing in that text separates it from a brief outage, so the exporter backs off and resends with the same `page` cursor.

**Monday, 02:20.** The page still fails, and so does every other page with content that B's key cannot decrypt. None of it is reported as `not_captured`, because the API never uses that value for an unusable key. A revoked, destroyed or unreachable key would look the same. The clue is that the failures keep recurring for B.

**Monday, 02:25.** The exporter marks B's condition as persistent and stops walking B's transcripts. It goes on reading transcripts for A and C, and session metadata for all three, since none of that is affected.

**Monday, 10:00.** An engineer opens the key management service and finds the key disabled.

**Wednesday, 02:00.** The key is usable again. The exporter still holds the cursor it saved on Monday, but messages cursors expire 24 hours after a walk's first page. It discards the saved value and restarts each of B's sessions without the `page` parameter.